INC-2044 is a fictional incident thread kept as a test fixture in Anthropic's oncall-kit GitHub repository, at `test-fixtures/corpus/threads/INC-2044.md`. Dated 2026-05-20, it opens at 10:17 with Mel Ortiz reporting code-host webhooks delayed org-wide and an incident showing on the provider's status page. At 12:05 Ortiz calls it over because merges are flowing again and the channel has been quiet for two hours. The problem returns at 16:20: the provider's webhook delivery pipe had degraded separately, on a different path from merges. The provider resolves both problems 90 minutes after the relapse.